**Finding known iPhone problems in a customer support integration**

Priya manages the mobile team at a furniture retailer. Her developers are adding Zoom customer support to the store's iPhone app, and she wants a list of known failures to check before anyone starts debugging from scratch.

The Zoom plugin for Claude has such a list. The plugin is partner-built and lives in the GitHub repository anthropics/knowledge-work-plugins. Its contact-center skill includes a troubleshooting page titled iOS Common Issues, at `partner-built/zoom-plugin/skills/contact-center/ios/troubleshooting/common-issues.md`.

The page gives a cause and a fix for five problems:

1. A service starts but its view never appears.
2. App background/foreground breaks the session.
3. A rejoin URL arrives but the rejoin fails.
4. Channel sessions are duplicate or stale.
5. The error callback signature has drifted.

Priya's team can match a symptom to one of these entries, then check the stated cause and apply the fix.